**A teammate read me the tracing flag for the Claude Rust crate over a call: "opentelemetry zero thirty-three." Dots, dashes or underscores?**

One dash and one underscore, with no dots. The Cargo feature of the Anthropic Rust SDK is spelled `opentelemetry-0_33`: a hyphen comes before `0`, and an underscore comes before `33`.

```bash
cargo add anthropic --features opentelemetry-0_33
```

Once the feature is on, the SDK emits an OpenTelemetry span, a trace record of one operation, for each request. The spans go to the tracer provider that your application registers, so that registration is your job. The `telemetry` entry in the crate's reference at https://docs.rs/anthropic shows the setup. The SDK itself is in beta.